Compliance API keys are created only after the Compliance API has been enabled for the organization. Anthropic offers two types: a Compliance Access Key, which has scoped permissions, and an Admin API key. Either type can retrieve, filter, and paginate the shared Activity Feed at `GET /v1/compliance/activities`, given the `read:compliance_activities` scope. Organizations on Claude Platform on AWS or Claude Models on Google Cloud (Anthropic managed) do not create these keys and use their platform's credentials instead.